An error result for the Claude API's text editor tool (`str_replace_based_edit_tool`) travels in a message with the `user` role. Inside it, a `tool_result` block holds the `tool_use_id` of Claude's call, the error text as `content`, and `"is_error": true`. The example here answers an attempt to view or modify a file that doesn't exist:

```json
{
  "role": "user",
  "content": [
    {
      "type": "tool_result",
      "tool_use_id": "toolu_01A09q90qw90lq917835lq9",
      "content": "Error: File not found",
      "is_error": true
    }
  ]
}
```